**I tried filtering artifact activity by group name, since `rbac_group_name` is in the response, and got a 400. Why?**

A field appearing in the response does not make it filterable. The Claude API's beta Get Artifact Activity endpoint, `GET /v1/organizations/analytics/artifacts`, supports exactly five `filter[]` dimensions:

- `artifact_type`
- `is_shared`
- `product`
- `rbac_group_id`
- `user_id`

Any other dimension is unsupported and returns a 400 error, which is what happened with `rbac_group_name`. To restrict results to one RBAC group, filter on its id instead, in the `dimension:value` form: `filter[]=rbac_group_id:{id}`. If you see a 400 on a filtered request again, compare the text before the colon with the five names above.